To set roles and seat tiers by hand again in a SCIM-provisioned Claude Enterprise organization, an admin has to stop the enforcement of those values from identity provider groups. The way to do that is to disable group mappings. Nobody already in the organization loses their current role as a result. People who join afterward arrive with the User role, so custom role permissions apply to them only after their role is switched to "Custom".